# Where the event stream is silent or acts on its own

A client of Claude Managed Agents (beta) learns about a session from its events. With async tools, the agent's tool use happens as calls inside scripts, and the stream departs from a simple request-and-reply pattern in both directions.

Some things happen and leave no event. On the primary thread, new calls fail after two stops, the budget and a refusal, and those failed calls are absent from the stream. After a refusal the failures last until the agent gives a response that isn't a refusal. The refusal itself can be invisible too. Idle events are the only ones that report it, so a working script delays the report, and if the agent reads a message first, the report never comes.

Other events appear that the client didn't send. To close a call, the server writes a result whose `is_error` is `true` (`isError` in Java and PHP, `IsError` in C# and Go). For a built-in tool that result is `agent.tool_result`, and for an MCP tool it is `agent.mcp_tool_result`. For one of the agent's custom tools it is `user.custom_tool_result`, so an event of that type may come from the server. An answer sent for a closed call leaves the call unchanged, though the thread can go `running` and return to idle.

Status can also change without a client event. If you update the agent's tools on the primary thread and remove the tool of a call that waits on you, the server closes the call, the script gets the error and continues, and the session can go `running`. That close can be held until the thread next runs, such as after a `user.message`, and a confirmation during the wait doesn't allow the call.